**`enable_rerank` in `tool_hybrid_search_similar_frauds`**

`enable_rerank` switches on an optional reranking stage in `tool_hybrid_search_similar_frauds`, the Python handler for precedent search in the Claude Cookbook fraud review agent (Claude Managed Agents with MongoDB Atlas). It defaults to `False`. When true, the handler fetches `k * fanout` candidates, with `fanout=5` by default. Reranking also needs a supplied `reranker` and a non-empty candidate list. `merge_rerank` then orders candidates by `relevance_score`, removes duplicate `transaction_id` values and keeps the top `k`.

```python
if enable_rerank and reranker is not None and candidates:
    results = reranker(query, [c.get("text", "") for c in candidates], top_k=k)
    candidates = merge_rerank(candidates, results, top_k=k)
else:
    candidates = candidates[:k]
```